`planning_text.replace(...)` is how the Claude Cookbook recipe "Generate synthetic test data for your prompt template" edits Claude's plan in Python. `planning_text` is the string holding the plan that Claude wrote before generating a test case. The sample edit swaps one phrase for a longer one that asks for a number on each entry. Your planning text might be worded differently, in which case the replace call has to be rewritten to match it.

```python
planning_text = planning_text.replace(
    "each with a question and answer format",
    "each with a question and answer format and associated number.",
)
```